**Q: We've been running a pooled budget on Claude Enterprise for a few weeks now, and honestly I can't tell whether I picked sensible amounts. What should I look at?**

Watch two signals. Pooled group budgets, in beta on Claude Enterprise plans, give a group one shared monthly amount, and its usage appears in the Pooled budget column in Organization settings > Usage. If a pooled budget is 75% used before the 20th of the month, consider raising it by 50%.

The second signal is the number of requests under Review requests, where users' requests for more usage appear. If users keep requesting more, raise the member monthly limit, which is the cap on each individual's spend.